Test fixtures are built complete, so a skill run only against them never meets a gap. Live data from a connected business tool is full of gaps, and a skill that has not been instructed otherwise takes each gap as good news. That is the structural explanation for why missing-data errors surface against real connectors rather than fixtures, as set out in `small-business/shared/absent-is-not-zero.md`, the "Absent is not zero" file of Anthropic's Small Business plugin.